**Troubleshooting Claude Science on a Mac**

These entries cover running Claude Science code locally through the Claude desktop app, where code runs by default in a virtual machine isolated from your other software.

*The "Let Claude Science run code on this computer" switch is missing or grayed out.* A missing switch calls for an app update first. For a grayed-out switch, or one still missing afterward, request an analysis in a Claude Science chat and choose your computer from the top menu, which reads **Cloud computer** or your computer's name.

*A job needs more memory or cores.* Open a chat that uses your computer, select **Compute** (the computer icon at the top right), and select your computer under **Remote compute**. Set **Memory limit** and **Processor limit**, then restart the app. When those limits still fall short, connect a server, lab machine or cluster.

*I can't turn on "Run directly on this Mac".* This setting is for Apple silicon Macs and runs code in a sandbox, with less file protection than the virtual machine. Find it in a chat that uses your Mac: select **Compute**, then your Mac. It needs app version 19.9903 or later. Team and Enterprise plans need 19.28495 or later, and an Owner must allow it. The setting affects every Claude Science chat on that Mac.

*That switch doesn't exist on my Apple silicon Mac.* It is absent when the Mac can't run the virtual machine, as on macOS 13. From app version 19.39161, the chat offers to run code directly instead. Reverse that choice by turning off **Let Claude Science run code on this computer**.

*Code doesn't run on macOS 13.* Update to macOS 14 or later to use the virtual machine.